**Daily briefs in Claude Tag after a DM limit**

Daily briefs are the two scheduled Claude Tag messages, a morning brief and an end-of-day wrap, that a Slack member without a Claude account can start from Claude's DM greeting. They pause when the member reaches a limit on organization-billed DMs: 7 days, $50 of usage (or a lower **Default spend limit**), or 50 sessions. The member then gets this message: "Your daily briefs are paused. Connect your Claude account to keep them going."